**The `Dockerfile` in the Claude apps gateway AWS bundle**

The `Dockerfile` in `examples/gateway/aws`, a working example in the `anthropics/claude-code` repository, builds the Claude apps gateway runtime image from the prebuilt `linux-x64` binary. It copies in your filled-in `gateway.yaml` and the AWS RDS certificate bundle. The config file contains no secret values, since every credential resolves at boot through `${VAR}` expansion. Because the config is part of the image, editing it means rebuilding under a new tag. The bundle's `setup.sh` script automates this by tagging images with a hash of the file.